**Messages, client copies and profiles on Amazon Bedrock from Python**

Passing a `profile` argument to the client became possible for Amazon Bedrock users of the Anthropic Python SDK on 2024-10-04 in version 0.35.0. The `copy` and `with_options` methods had arrived on 2024-04-09 in version 0.25.0, and the Messages API on 2024-03-04 in version 0.18.0. All three additions went to the SDK's Bedrock client.